**Q: What does "mocking a connector" concretely mean in launch-your-agent?**

In Anthropic's launch-your-agent skill for Claude Code, a mocked connector takes one of two forms. It can be an outbox of schema-true payloads, or it can be a stubbed custom tool that stands in for the real connector. The patterns and typical endpoint schemas are in the skill's `references/mock-connectors.md`.

The aim is a small upgrade later. With the mock in place in v0, the first version of the Claude Managed Agents agent, v1 is just the swap to the real MCP server plus vault. The skill uses mocking as its default for delivery connectors such as Slack and email, which take real setup.